News of service incidents and product updates started reaching Claude for Government administrators by email with release 2026.11.24.1. The messages come from Anthropic, but an administrator who searches an inbox for them should look for a different sender name: the sender is **Claude for Government**.